Tracking a role such as provider or deployer for every AI system, and the tier each system falls into under the EU AI Act, is one job of the practice profile in Anthropic's AI Governance plugin (`ai-governance-legal`, in the claude-for-legal repository). Those per-system details live in the section called the AI system inventory. To edit them with the tool built for that section, a user runs `/ai-governance-legal:ai-inventory`.